The continue-scan recipe in the Claude Security plugin for Claude Code sends Claude back to the recipe of the original scan, stored beside it: `scan-codebase.md` if the stopped `Workflow` call's `mode` is `scan`, and `scan-changes.md` for any other mode. From that point the reread recipe's wait, `save_result.py` step, Delivery and delivery message apply. When the call's result has already arrived, Claude makes no new call and goes on from the `save_result.py` step.